A technical writer is compiling a timeline of governance in the Model Context Protocol (MCP) community. For the group rebuilding the inspector, she has only a note reading "spring 2026?" and no idea who wrote its founding document or why.

The changelog of the Inspector V2 Working Group charter settles it. The initial charter was adopted on 2026-04-11, and the stated reason was compliance with SEP-2149. Its author was Cliff Hall, credited as Co-Lead. Hall, of Futurescale, leads the group together with Ola Hungerford of Nordstrom and Bob Dickinson of TeamSpark.ai. The group is building Inspector V2, a new web-based MCP inspector redesigned for maintainability and reliability, with CLI and TUI versions that share its code. Her timeline entry now reads: April 11, 2026, initial Inspector V2 charter adopted for SEP-2149 compliance, written by Cliff Hall.